**`ant beta:sessions create` with a versioned `--agent`**

`ant beta:sessions create` starts a session, a beta resource of the Claude API, from the `ant` CLI. Its `--agent` flag is structured and carries the agent's `type`, `id` and `version`, while `--environment-id` and `--title` are scalar flags:

```bash
ant beta:sessions create \
  --agent '{type: agent, id: agent_011CYm1BLqPXpQRk5khsSXrs, version: 1}' \
  --environment-id env_01595EKxaaTTGwwY3kyXdtbs \
  --title "CLI docs test session"
```

The `--agent` value above uses relaxed YAML-like syntax, in which keys are unquoted and quotes around strings are optional. Strict JSON is accepted too.